**Q: I'm new to Claude Code and heard it can make charts in the terminal. My guess is that I just ask for one in my prompt. Is that really how it works?**

That is how it works. According to Anthropic's November 20, 2026 changelog entry, the way to start is to ask Claude Code for a chart. The drawing is handled by easel, a mod built into Claude Code. Asking applies where easel is available, which the entry lists as Claude Code 2.1.330 on macOS and Linux, on Pro and Max plans and on eligible Team and Enterprise plans.